**Longer-lasting messaging between Claude Code sessions**

Thirty days replaced 10 round trips as the cap on how long sessions on separate computers can exchange messages, in the Claude Code 2.1.361 release of January 6, 2027. A user picks the number of days in `/config`. Switching to bypass mode, running `/cd`, or changing a folder's settings also stopped cancelling two choices for messages between one's own sessions, namely "Always deliver" and "stop asking".